**Event fields in a Claude Code `ui.render` hook**

`e` is the event object that a Claude Code mod's JavaScript `ui.render` hook receives when Claude Code is about to draw a render site, meaning a place in the interface where a mod can draw. Its fields describe the request:

- `e.component` names the render site.
- `e.surface` says which app is drawing.
- `e.props` holds the site's own data.
- `e.requestId`, for a pane, is the `id` the pane was opened with.